Claude Cowork, Anthropic's desktop application for multi-step document projects, is recommended in the Claude Science product guide for study- and submission-level work that spans folders and apps. The guide's examples include reviewing every site monitoring report in a study folder, reconciling a TMF (trial master file) section, and drafting a CSR (clinical study report) section from a folder of TLFs (tables, listings and figures). Its product matrix adds another: reviewing SAE (serious adverse event) narratives in a folder against the protocol and flagging any that meet expedited reporting criteria.